Tomás, head of operations at a small publishing house, has heard that Claude can give staff their tool connections automatically through the company's sign-in system. Before he asks the IT contractor to look into it, he wants to know whether his company qualifies and whether it can simply be switched on.

The feature is enterprise-managed authorization, which lets admins provision MCP connectors for an organization through its identity provider, starting with Okta. It is aimed at IT and admins. As announced on June 18, 2026, it is in beta on Claude's Team and Enterprise plans, and organizations need to apply for access. Tomás therefore has two things to do: confirm that the publishing house is on a Team or Enterprise plan, and have it apply for the beta.